**Q: The RevenueCat plugin for Claude Code is just a handful of slash commands, right?**

Slash commands are only part of it. The RevenueCat plugin has four of them, and it also has three specialized agents for more involved tasks.

The commands are:
- `/rc:status`, for an overview of the project configuration
- `/rc:create-app`, for setting up an iOS or Android app
- `/rc:create-product`, for creating subscriptions, consumables, or one-time purchases
- `/rc:apikey`, for retrieving public SDK keys with code

The agents are Project Bootstrap, which automates full project setup from scratch; Troubleshooting, which diagnoses subscription and purchase issues; and Paywall Builder, which creates styled paywalls integrated with the app's design system.